The redlining workflow is the docx skill's procedure for document review. It lets Claude plan comprehensive tracked changes using markdown first and then implement them in OOXML, the XML format inside a Word file. The skill, which Anthropic printed as an example in its November 19, 2025 article on creating Skills, attaches a warning to the workflow: "**CRITICAL**: For complete tracked changes, you must implement ALL changes systematically."